A QA tester is drafting test cases for a Windows desktop client that embeds Zoom calls. She wants a list of every call state the starter code reports by name, so her plan covers each one.

That list comes from the `MeetingServiceEventListener` template in the Windows Meeting SDK reference of the partner-built Zoom plugin, kept in Anthropic's knowledge-work-plugins repository. Its `onMeetingStatusChanged` method has a case for eight Zoom Meeting SDK `MeetingStatus` values:

1. `MEETING_STATUS_IDLE`
2. `MEETING_STATUS_CONNECTING`
3. `MEETING_STATUS_WAITINGFORHOST`
4. `MEETING_STATUS_INMEETING`
5. `MEETING_STATUS_DISCONNECTING`
6. `MEETING_STATUS_RECONNECTING`
7. `MEETING_STATUS_FAILED`
8. `MEETING_STATUS_ENDED`

Each case prints a line such as "Meeting status: WAITING FOR HOST". Anything outside the eight is logged as unknown, with the value included:

```cpp
default:
    std::cout << "Meeting status: UNKNOWN (" << status << ")" << std::endl;
```

Her plan therefore needs eight named cases and one for the unknown branch.